**What goes at the end of the URL for a group's managed settings?**

*I'm new to this API. The path ends with something in curly braces. Do I type the group's name there, like "engineering"?*

It takes the group's ID rather than a name. The Claude API's Get RBAC Group Claude Code Managed Settings endpoint has one path parameter, `rbac_group_id`. It is a string holding the RBAC Group's ID, and these IDs start with the prefix `rbac_group_`. A filled-in request line looks like this:

```
GET /v1/organizations/claude_code/managed_settings/rbac_groups/rbac_group_012rppKaSVsmTo6NqRDXQXNF
```

The endpoint is part of the Claude Code Managed Settings API, a beta for Claude Enterprise organizations only. Send the header `anthropic-beta: ce-claude-code-managed-settings-2026-10-06` with it, or the call returns `404`.